**Precedence of `reason` in a `thinking_dropped` entry**

`reason` on a `thinking_dropped` entry holds a single value, even when the removed block would fail more than one binding check. The beta Messages API picks it in this order:

1. `organization_binding_mismatch`
2. `end_user_binding_mismatch`
3. `model_binding_mismatch`
4. `prefix_binding_mismatch`

A block that fails both the model check and the prefix check is therefore reported as `model_binding_mismatch`. These entries are part of the `input_transformations` response array, which requires `anthropic-beta: thinking-binding-controls-2026-08-01`.